# Built-in connector write tools in scheduled runs

A built-in connector's write tools make a scheduled run in Claude Desktop on third-party (3P) wait for approval by default. One exception is a Claude tab task running in the **Auto** permission mode, where the safety classifier decides on most of these calls without asking the user. A second applies in version 20.12914.0 or later: most Microsoft 365 write tools don't hold up a Code tab run in **Auto** or bypass permissions mode, even when `mcpScheduledTaskApprovalLifetimeDays` is set. Setting the tool to `"ask"` keeps the prompt.